**`web_search` and `web_fetch` in Claude Managed Agents**

`web_search` and `web_fetch` run on Anthropic's servers, not in the sandbox, in Claude Managed Agents (beta). Each is limited by the tool's own domain list and by your organization's web search and web fetch settings in the Claude Console. In a `limited` cloud environment, meaning one with limited networking, the environment's allowed hosts limit these two tools as well.